# Before and after: reading a Claude Tag Bundle snapshot that lost its wildcard

Two snapshots of a Claude Tag Bundle's GitHub repositories show what replacing an `owner/*` entry changes. A Bundle gives Claude repository access wherever it is attached in Slack. Each snapshot comes from one Python SDK call to the Claude Tag API, which is in beta and limited to Claude Enterprise organizations:

```python
client = anthropic.Anthropic()

result = client.beta.organization.claude_tag.bundles.repositories.retrieve(
    "capp_011CZkZjLP1cWxj5EtMmdgbq"
)
```

`result.repositories` is the write access list, and `result.read_only_repositories` is the read-only list.

**Before**

```json
{
  "type": "bundle_repositories",
  "bundle_id": "capp_011CZkZjLP1cWxj5EtMmdgbq",
  "repositories": ["acme-labs/*", "acme/api"],
  "read_only_repositories": ["acme/docs"]
}
```

Claude reaches repositories through its GitHub App, and the App's installation in a connected GitHub organization determines its reach. Here `acme-labs/*` stands for everything that the App reaches in `acme-labs`. Say that is `vision`, `speech` and `archive` today. Repositories that the App reaches later would be covered too.

**After**

```json
{
  "type": "bundle_repositories",
  "bundle_id": "capp_011CZkZjLP1cWxj5EtMmdgbq",
  "repositories": ["acme-labs/vision", "acme-labs/speech", "acme/api"],
  "read_only_repositories": ["acme/docs"]
}
```

The team wanted `acme-labs/archive` out of the Bundle, so the wildcard gave way to the two repositories worth keeping. The update's own response had this same shape, with both lists as they stood after the change.

**What differs**

- `acme-labs/archive` is no longer covered by this Bundle's lists.
- A repository that the App starts reaching in `acme-labs` next month isn't covered either.
- The two named entries counted as additions. Organizations with restricted changes can't add repositories, so this edit isn't possible for them.

Making `acme-labs/archive` read-only would call for the same replacement, since the two lists can't overlap.